**Why plan mode approval can be unavailable in a channel session**

A Claude Code session that receives channel events may have no multiple-choice questions and no plan mode approval. Both depend on a person answering in the terminal, so leaving them active could stall the session as it waits for input. Claude Code therefore switches off tools of that kind when channels, which are in research preview, run in non-interactive mode, the mode you start with the `-p` flag.